**Q: What is a "credential helper" in Claude Desktop on 3P? Is it a service I have to host somewhere?**

You don't host it as a service. A credential helper is an executable that you provide on the user's machine, and its job is to print a short-lived inference token to stdout. Claude Desktop on 3P runs it whenever the app needs a credential for the configured inference provider. The app caches the output for a configurable time, set with `inferenceCredentialHelperTtlSec` (default 3600 seconds), and runs the helper again when the credential expires. You tell the app where the executable is by putting its full path in the `inferenceCredentialHelper` key.